One migration change to Claude Sonnet 5.6 arrives without any error: Messages API requests that never asked for thinking start running with it. This affects code coming from Claude Haiku 4.5, Claude Sonnet 4, Claude Sonnet 4.5, or Claude Sonnet 4.6, where leaving the setting out meant no thinking. The difference lies in how an absent `thinking` field (`Thinking` in C# and Go) is treated, which Claude Sonnet 5.6 handles by running with thinking.